Floating-point rounding never touches a spending cap in Claude Managed Agents (beta), because the API takes the figure as text rather than as a number. The text holds a whole count of US cents, with no decimal point. Ten dollars becomes `"1000"`, five dollars becomes `"500"`, and a dollar and a quarter becomes `"125"`. That string is the `amount` field of `max_list_cost`, the object in a session's `budget` that defines the ceiling.